**Q: My service already has three or four speed optimizations. If a message thread works in a clean demo, can I assume it will work in the service?**

A clean demo doesn't answer that. On the Claude API, a message thread lets each call after a conversation's first send only its new messages, but threads have field rules (including which fields a thread holds fixed) and a set of unsupported features. Every latency lever that runs alongside the thread needs checking against both.

Take your optimizations one at a time. The known trouble spots are levers that change a setting mid-conversation, such as a model router or an edit to `system` or `tools`, and levers that send one call twice, such as hedged requests and client retries.